Workplace analyst Kenji wants readings from the sensors in his company's meeting rooms, and a teammate wants the web address of a room's on-screen controller. Kenji has noticed that most Zoom Rooms permissions come in pairs, so he looks for a second version of each.

These two endpoints are exceptions. The partner-built Zoom plugin in Anthropic's knowledge-work-plugins repository lists granular OAuth scopes, the permission strings for individual Zoom API endpoints, in `granular-scopes.md`. It gives each of the two an `:admin` scope and no `:master` variant:

| Endpoint | Scope |
|---|---|
| Get Zoom Room sensor data | `zoom_rooms:read:sensor_data:admin` |
| Get Zoom Rooms virtual controller URL | `zoom_rooms:read:virtual_controller:admin` |

By comparison, List Zoom Rooms appears as both `zoom_rooms:read:list_rooms:admin` and `zoom_rooms:read:list_rooms:master`. Kenji writes down one string for sensor data and one for the controller URL.